**To line my own logs up with Anthropic's results, I want to convert my Claude Sonnet 5 token counts to dollars the same way. Which rates go in?**

Use $2 USD per million input tokens and $10 USD per million output tokens. Those are the Claude Sonnet 5 prices behind the figures in Anthropic's "Optimizing for cost and intelligence" guide.

At those rates, a job with 3 million input tokens and 1 million output tokens comes to $6 plus $10, or $16 USD. That sum covers plain input and output only. If your logs include prompt-cache reads, those have their own price, which differs by model. The guide's Claude Sonnet 5.5 runs of September 24, 2026, share the same $2 and $10 rates.